**Our platform team is about to roll out Claude Code company-wide. Is there a sensible sequence for putting the controls in place?**

Yes. The Claude Academy AI-native SDLC playbook lists them in roughly the order a platform team would roll them out:

1. Setting up Claude Code for your organization (the admin decision map, and the place to start)
2. Settings reference and precedence
3. Server-managed settings
4. Permissions
5. Sandboxing
6. Hooks
7. Skills
8. Plugins and private marketplaces
9. Managed MCP
10. Enterprise deployment
11. Enterprise network configuration
12. Monitoring and the analytics dashboard
13. Compliance API
14. Security model

Treat the order as approximate, since the playbook presents it as a rough sequence and not a strict one.